An oncologist, Dr. Haddad, expects that some patients in his trial will have to pause infusions after a bad blood result and perhaps resume later. His draft says only that dosing "may be stopped". Section 7.1, Discontinuation of Study Intervention, in the NIH/FDA clinical trial protocol template in Anthropic's anthropics/healthcare repository asks for much more detail. He should describe the criteria for discontinuing the intervention, such as halting rules, including any monitoring tests and their associated clinical decision points. He should give reasons for temporary discontinuation, for example the type and quantity of adverse events, and clearly state the length of time if applicable. Finally, the template asks him to describe the data to be collected at the time of discontinuation and the approaches for restarting administration of, or rechallenging with, the study intervention.